`BrowserStateTabEntry` describes one open browser tab in the `tabs` inventory of a `browser_state` block in the Claude Messages API. Its `tab_id` is the caller-assigned identifier for the tab. The `title` and `url` describe the page the tab is currently showing and may be empty strings; a blank tab legitimately has both empty. The `active` field marks the tab that is active after the call, and exactly one entry is marked whenever `tabs` is non-empty.